**Will an MCP client block an install command that asks for elevated privileges?**

*I assumed SEP-1024 makes clients automatically refuse any local server install that wants admin-level rights. Is that how it works?*

The protection SEP-1024 describes depends on you, the user. This Final Model Context Protocol (MCP) proposal, created 2025-07-22, requires clients with one-click local server installation to display the exact command without truncation and to offer a cancel option. Its stated benefit for privilege escalation is that users can identify commands requesting elevated privileges and reject them. If you approve such a command despite the warning, that falls under the residual risk the proposal calls user override. Since SEP-1024 is a historical record of the accepted design, check the current MCP specification for authoritative requirements.